**Q: Our admin controls plugins and hasn't made the Design plugin available. I assume that means I can't run a pattern consistency audit in Claude Cowork until they do?**

You can run it now. The Design plugin is optional for a pattern consistency audit, the check where Claude finds existing product surfaces that already solve a design problem and recommends one to reuse. If your admin manages plugins and Design isn't available yet, skip that setup step, because the audit prompt works without it. What the plugin adds is a head start: it ships `/design-handoff` and other design-system skills that are already structured to inventory components and cross-reference where they live, which suits this kind of audit.